`projectCoordinatorEnabled` is the Claude Desktop on 3P key that lets Claude coordinate an organization's projects. When an administrator turns it off, people keep their projects and tasks, and they can read project chats but not send messages there. The app's Free up space option then deletes a thread's files with the thread. Scheduled tasks keep running, even in paused projects; turning off `scheduledTasksEnabled` stops them.